Two teammates on a trivia quiz generator disagree. One pointed a workspace at their Google Cloud Storage bucket by clicking through settings and never touched a review option. The other, who scripts everything, assumes the script can skip it too.

Enterprise Frontier Safeguards (EFS, in beta) always runs with Anthropic Human Review off, so reviewing Safety Cases falls to the quiz team itself. The two routes get there differently. Saving the workspace in the Claude Console turns the review off, which can take up to 2 hours. An Admin API attach alone doesn't, so the same request must set `inference_data_privacy.human_review`. In Python:

```python
client = anthropic.Anthropic()

client.beta.organization.workspaces.update(
    "wrkspc_01AbCdEfGhJkLmNpQrStUvWx",
    inference_data_privacy={
        "safeguards_storage": {
            "type": "external",
            "external_storage_id": "estrg_01SDCCSbTxrXDpWc1phhtcfK",
        },
        "human_review": {"type": "disabled"},
    },
    betas=["efs-2026-10-01"],
)
```

Turning the review off through the API can also take up to 2 hours.